**Q:** A colleague says read-only access to Files on Claude Platform on AWS shows names and metadata but never the contents. I'd like to be sure before I attach it to our dashboard role. True?

**A:** Your colleague is mistaken. The IAM action `GetFile` authorizes both `GET /v1/files/{id}` for metadata and `GET /v1/files/{id}/content` for the download, so a principal with read-only access can fetch the file bytes. The remaining Files routes have one action each in the `aws-external-anthropic` namespace: `CreateFile` for `POST /v1/files`, `ListFiles` for `GET /v1/files`, and `DeleteFile` for `DELETE /v1/files/{id}`. If the dashboard only lists files, grant `ListFiles` and leave out `GetFile` and any `Get*` wildcard. CloudTrail treats all four actions as Data events, which are data-plane operations.